**A coupon amount that nobody mentioned**

Suppose a prompt asks Claude Opus 5.6 for a checkout total but never gives the value of the shopper's coupon. Extra reasoning can't produce that number, because Claude works only from the prompt it was sent, any tool results, and its training. The amount has to reach Claude through the prompt or a tool result. This limit holds for thinking, the Claude Platform feature that gives Claude room to reason before answering but supplies no additional facts.